A financial planner receives a forwarded post saying a certain savings rate is available "today". The number may have been accurate once, and the post mentions no conditions. She wants a check that looks beyond whether the figure ever appeared somewhere.

In the research agent of Anthropic's claude-agent-sdk-demos repository, the `/fact-check` command covers this in its fourth step, context analysis, which comes after each component has received a verdict. The step has Claude ask three questions, worded in the command file as follows: "Is the claim missing important context?", "Is it outdated information presented as current?" and "Are there caveats being omitted?"

The second question targets the old figure presented as new, and the third targets the missing conditions. The report the command produces also has an IMPORTANT CONTEXT section for anything needed to understand the claim fully.